**On-call runbook: the agent reports failed fetches, but every Claude API call shows 200**

This pattern is expected. When the web fetch tool fails, the Claude API still answers with a 200 (success) status and describes the failure in the response body. Claude is handed the error result and the turn continues, so monitoring based on HTTP status will not register the failure.

**Step 1. Find the block.** Search the logged response for a `web_fetch_tool_result` whose `content` has the error type:

```json
{
  "type": "web_fetch_tool_result",
  "tool_use_id": "srvtoolu_a93jad",
  "content": {
    "type": "web_fetch_tool_result_error",
    "error_code": "url_not_accessible"
  }
}
```

**Step 2. Read `error_code`.** It is one of ten values: `invalid_tool_input`, `url_too_long`, `url_not_allowed`, `url_not_in_prior_context`, `url_not_accessible`, `too_many_requests`, `unsupported_content_type`, `content_too_large`, `max_uses_exceeded`, or `unavailable`.

**Step 3. Separate the codes that sound alike.**

- `url_not_accessible` reports that fetching the content ended in an HTTP error. `unavailable` reports an internal error instead.
- `too_many_requests` means that a rate limit was exceeded. `max_uses_exceeded` means that the maximum number of web fetch uses was exceeded, so look at the `max_uses` value on the tool definition.

**Step 4. For `url_not_in_prior_context`, test both causes.** Web fetch only retrieves URLs that showed up earlier in the conversation. First, search the transcript to see whether the address was ever there. If it was, inspect the tool's `url_sources` parameter, which controls the places that fetchable URLs may come from. The same code is returned when the address appeared only in places that `url_sources` excludes, so a configuration change can produce it even though the link is visible in the transcript.